Support for workload authorization grants (beta) in a self-hosted Claude Managed Agents release doesn't mean that it accepts every grant setting you use today. Releases differ in which settings they have under `agent_identity.wag`. When you roll back and the older server refuses to start, check whether your configuration holds a value that the older release doesn't know. The one to look for is `client_id`: any release without that setting fails at startup if it's set.